In production, a person decides every change to a sandboxed agent's starting network policy. Extra access arrives one of two ways: a pull request that edits `policy.yaml`, or going back to the Discover phase in staging. Removing unused access starts from a report that someone reads, produced by leaving the `--apply` flag off. In the Run phase of the NVIDIA OpenShell openshell-policy quickstart in anthropics/claude-quickstarts, the command that produces that report is `agentpolicy shrink`.